`--check-integrations` is a flag of the `cold-start-interview` skill in the `ai-governance-legal` plugin from Anthropic's `claude-for-legal` repository. It re-scans the available MCP connectors and refreshes the `## Available integrations` table in the practice profile, the plugin's config `CLAUDE.md`, without re-running the full interview. The skill recommends it after a new connector has been set up, naming Slack, document storage and scheduled-tasks.

```
/ai-governance-legal:cold-start-interview --check-integrations
```